**Which Claude Desktop version is needed to monitor Cowork sessions?**

Version 1.1.4173 of Claude Desktop is the earliest that allows local desktop Cowork sessions to be monitored. Version 1.22209.3 is the minimum for monitoring Cowork sessions running in the cloud, a category that spans desktop, web, and mobile. These two thresholds belong to OpenTelemetry monitoring for Claude Cowork, the event-export feature that organizations get on a Team or Enterprise plan.